**Q: If I hook up BambooHR, can Claude tell me who someone's manager is?**

Yes. According to the BambooHR listing in the Claude marketplace, Claude can tell you who reports to whom once BambooHR is connected, so reporting lines are something you can ask about directly. Claude can also pull an employee's job history. Both belong to the employee record lookups that the BambooHR connection provides. One condition applies to these questions: Claude makes every request as the BambooHR user who connected, and it operates under that account's access.